**Do I have to download all of my organization's Claude usage and filter it myself, or can I ask for just one API key or model?**

You can filter on the server. The Claude API's legacy Messages usage report, `GET /v1/organizations/usage_report/messages`, accepts optional array query parameters that restrict the usage it returns: `account_ids[]` (user account IDs), `api_key_ids[]`, `service_account_ids[]`, `workspace_ids[]`, `models[]`, `context_window[]`, `inference_geos[]`, `service_tiers[]` and `speeds[]`. This request limits the report to one model:

```bash
curl -G https://api.anthropic.com/v1/organizations/usage_report/messages \
    -H 'anthropic-version: 2026-10-21' \
    -H "Authorization: Bearer $ANTHROPIC_API_KEY" \
    -d 'starting_at=2025-08-01T00:00:00Z' \
    -d 'models[]=claude-opus-5-5'
```

For a single key, use `api_key_ids[]` the same way. The endpoint is legacy, and new integrations belong on `GET /v1/organizations/analytics/usage`.